**The life of one project file across a CMEK setup on Claude Enterprise**

Follow a file named `style-guide.md` in a Claude Enterprise project whose organization adds a customer-managed encryption key (CMEK), its own key for encrypting its data, on October 5, 2026.

*August.* A member uploads the file, and it is indexed for search. No customer key exists yet, so the indexed content is under Anthropic's key.

*October 5.* The key is added. It doesn't necessarily apply at once: taking effect can require up to a day. From that moment, chats and project files that are added or updated are indexed under the organization's key.

*Late October.* Nobody has touched `style-guide.md`, so its indexed content is still under Anthropic's key and stays there until the file is updated or deleted. Revoking the organization's key now wouldn't lock that older index.

*November 3.* A second file, `glossary.md`, joins the project. Because the key was added before December 10, 2026, and this upload falls between key setup and that date, `glossary.md` might not show up in search until its next update.

*December 15.* A member edits `style-guide.md`. The update comes after the key took effect, so the file is now indexed under the organization's key.

To reach the project, that member typed its name into a search box that looks up projects. Boxes that find items such as projects, artifacts, or members by name send the typed terms in the request URL, on the web and in the apps alike. Those terms might be recorded in logs that the organization's key doesn't encrypt.